**An authorization server must return the issuer it advertises**

The issuer that an authorization server advertises in its OAuth metadata and the issuer it sends back in the `iss` parameter of its redirect need to be identical for an MCP sign-in from Claude Code to succeed by default. Correcting a difference is a server-side job. As a Claude Code user, retry the sign-in from the `/mcp` command, and tell the server operator if you again see `Issuer mismatch in authorization response`.